A structural engineer named Tomás needs two things from his AI assistant during a working day: reference data he can look up, and algorithms that can process it. He would prefer one addition to his setup that covers both.

The Wolfram MCP Server, listed in the Claude Marketplace, is built around that pairing. It integrates two Wolfram products, Wolfram Language and Wolfram|Alpha, and through this integration it gives an AI environment access to curated data and sophisticated algorithms. Wolfram Language is the language into which a user's query is converted for precise evaluation, according to the Wolfram listing.

For Tomás, a single server therefore supplies both the data and the algorithms. He can connect it from the Wolfram listing in the Claude Marketplace by choosing "Add to Claude".